**Q: Our Binder Gauntlet trial on PD-L1 went smoothly, but I suspect that's a soft test and our real targets will be tougher. Is that fair?**

That matches what the Binder Gauntlet guide says. It describes PD-L1, whose IgV domain is the skill's public sample target, as a well-studied, rigid, single-domain target with a known functional face. According to the guide, those properties make it two things at once: a fair test of your setup and an easy case for the method.

The guide's warning is direct: "Your own targets will probably be harder." Read the sample run as a check of your setup on an easy case for de novo miniprotein binder design.